An astronomy-club observing assistant calls several tools and writes long answers. Its maintainer wants to know whether Anthropic's cost figures for summarizing long chats on Claude Haiku 5.5 describe a workload like this one.

Those figures come from an October 21, 2026 test of compaction at a token threshold on the Messages API, and the setup differs from the assistant's. The test defined no tools. It used adaptive thinking, the model's default effort (`medium`), the 5-minute cache, a cache breakpoint on a 5,000-token system prompt, and automatic caching. Assistant turns were a single word, except that a reply holding a compaction block was sent back whole.

Four settings ran three sessions each (triggers of 150,000, 90,000, and 50,000 tokens, and no compaction), and costs within a setting agreed to within 4%. With tools and long replies in play, the maintainer should price real sessions from their `usage` fields.